`o-xxxxxxxxxx` is a placeholder, not a real AWS organization ID. It fills the `aws:PrincipalOrgID` condition in the trust policies of the published, review-only copy of Anthropic's Enterprise Frontier Safeguards (EFS) CloudFormation template for a customer-held S3 bucket:

```yaml
aws:PrincipalOrgID: o-xxxxxxxxxx
```

The value stands in for Anthropic's AWS organization ID, so that copy must not be deployed. The Claude Console supplies the file that is meant for deployment.